One-to-one direct messages with `@Claude` in Slack work differently from Claude Tag channel sessions when the member has connected a Claude account. The DM runs on that member's own claude.ai account and uses their personal connectors, and the work is attributed to the member. Pull requests are the exception: the Claude GitHub App authors them from DMs just as it handles code work in channels.